**A teammate claims that switching on Bedrock's logging means Anthropic and AWS get to read our Claude prompts. True?**

No. Turning on Amazon Bedrock's invocation logging service does not give AWS or Anthropic any access to your content. The service is a Bedrock feature that lets you log the prompts you send and the completions you get back when you use Claude, for example through the `bedrock-runtime` endpoint. Anthropic recommends logging your activity on at least a 30-day rolling basis so that you can understand your usage and investigate any potential misuse. Setup instructions are in the AWS guide at https://docs.aws.amazon.com/bedrock/latest/userguide/model-invocation-logging.html.